Each month, a fund controller walks her team through the same checklist to finish the books, and most of their hours go into preparing schedules before anyone can review them. She would like the team's time to go to the review instead.

Anthropic's guide "The AI investment firm" describes how Claude can prepare the month-end close for review. The finance team first saves its month-end checklist as a skill. Claude then works through that checklist using the firm's books or shadow books and the fund administrator's extracts.

From those inputs, Claude prepares the accruals, roll-forwards, allocations, draft journal entries, variance commentary, and close report. All of it goes to the team to review, and the journal entries are drafts. The guide names Anthropic's finance plugin as a starting point for the journal entries, reconciliations, and variance analysis.